An engineering manager, Aiko, is writing onboarding notes and needs to list what happens, and in which order, up to the point where a design is chosen in her team's guided feature workflow.

Her team uses the Feature Development Plugin from Anthropic's `claude-plugins-official` repository, whose `/feature-dev` command runs a 7-phase workflow. The first four phases, each with its goal, are:

1. **Discovery**: understand what needs to be built.
2. **Codebase Exploration**: understand relevant existing code and patterns.
3. **Clarifying Questions**: fill in gaps and resolve all ambiguities.
4. **Architecture Design**: design multiple implementation approaches.

Aiko can note that Phase 3 draws on the codebase findings as well as the feature request, and that it waits for the user's answers. Phase 4 ends by asking the user which approach they prefer.